**Telling the Claude API which RBAC Role to return**

To choose which RBAC (role-based access control) Role comes back from the beta Get RBAC Role endpoint, a Claude Enterprise organization writes the role's ID into the URL path as a string. For the role `rbac_role_016J8xVtKpDq3Wy9ZmN2hR4s`, the request line looks like this:

```
GET /v1/organizations/rbac_roles/rbac_role_016J8xVtKpDq3Wy9ZmN2hR4s
```

That last segment is the endpoint's single path parameter, and its name is `rbac_role_id`. The RBAC Roles API is limited to Claude Enterprise organizations.